**We've used hand-rolled streaming formats for years. If we switch to the relay in Claude's TypeScript SDK, it presumably strips internal stuff like tool calls for us?**

It doesn't. The relay is a pair of calls: `stream.toReadableStream()` on the server, returned as `new Response(stream.toReadableStream())`, and `MessageStream.fromReadableStream(res.body!)` in the browser, imported from `@anthropic-ai/sdk/lib/MessageStream`. Together they spare you from inventing and maintaining a wire format, meaning the encoding that carries chunks between your server and client.

Filtering is not part of the job. Whatever events the Claude stream produces arrive in the browser, thinking and tool calls included. If your old format dropped those on purpose, switching to the relay loses that behavior. For an app whose users should see only the answer, the server has to send just the text.